**Our admin bought more usage credits an hour ago, so Claude should have resumed the stalled Slack task by now. Nothing's happening. Is it broken?**

It isn't broken; it's waiting for a mention. Adding usage credits in claude.ai doesn't restart Claude Tag work that stopped with "This request needs usage credits that aren't available". Once an admin has enabled or purchased credits for the organization, someone has to mention Claude in the same Slack thread to retry.

Use the original thread instead of opening a new one. The session is still there, and the retry continues with that thread's conversation and context.